Killing a backgrounded session's process from outside Claude Code used to lead to a restart by Claude Code's supervisor. With v2.1.211 the session was marked stopped in that case. The release also respected any stop already written to disk, unless one of your replies had yet to reach the session. The external-kill change covered sessions that had been backgrounded by pressing `←` or by running `/background`.